**I'm new to self-hosted Claude Managed Agents. When a workflow script spins up a bunch of agents, are those separate sessions? And what are they allowed to do?**

They aren't separate sessions. With dynamic workflows (beta), the agents that a script starts run as threads of the same session. An agent defined by the script gets the tools, credentials, and permission policies of the session's agent.

Keep the two kinds of access apart. The script itself runs in an interpreter that keeps it away from files, the network, and credentials. The agents it defines have whatever the session's agent has, so that agent's configuration tells you what they can reach.